A quality manager at a call center wonders whether a customer feedback plugin for Claude has anything related to support reviews or help articles, or whether it only handles raw comments. The tool list for Unwrap, a plugin in the Claude marketplace for searching and analyzing customer feedback, includes six names that bear on his question:

```
search_documentation
read_documentation_article
query_support_iq
query_manual_qa
find_focus_areas
review_focus_area
```

They fall into pairs by name. Two refer to documentation, one for searching and one for reading an article. Two are query tools, `query_support_iq` and `query_manual_qa`. The final two refer to focus areas, one for finding them and one for reviewing a single area. Unwrap's listing presents them as names only, as part of its 24 tools.